**Can the FINNY connector for Claude list my campaigns? And in what order?**

Yes. The FINNY connector, which links a FINNY account to Claude, shows your campaigns newest first. Each campaign in the list comes with three details: its status, its channels and its launch date. When you already know which campaign you want, the connector can also search campaigns by name, so you could ask Claude to find one by its title. Among the connector's seven tools is one named `list_campaigns`, and requests are made in plain language.